**Who can get a contributor's fork reviewed**

When a pull request arrives on GitHub from a fork, the person asking Claude to review it must have write access to the base repository. That person adds a fresh top-level comment to the open pull request, with the full command on a single line at the very beginning. Inline comments on diff lines, review bodies and edited comments don't count. Under those conditions, `@claude review` starts a Claude Code Review run on the fork's pull request.